An account rep spends most of an afternoon pulling numbers and assembling a recap before each monthly check-in with a client. With many clients, the preparation crowds out the meetings themselves, and he wonders how much of it could be drafted for him.

Account reps at Impel, a company building AI for automotive dealers and OEMs, had the same burden. Anthropic's customer story reports that they hand-assembled every monthly business review for dealers, at 3 to 4 hours each. Impel's account teams now build one in about 30 minutes, which the story summarizes as 85% less prep time per dealer business review.

The change comes from how the brief is produced. Claude drafts each brief straight from Impel's data in Snowflake, and it surfaces the moments worth spotlighting for that dealer.